**carta-agm-deck-builder**

`carta-agm-deck-builder` is one of the skills included in the Carta Investors plugin on the Claude marketplace. It builds a branded slide deck for an AGM, the annual general meeting, aimed at a fund's LPs (limited partners). The material comes from the fund manager's live Carta fund data, including performance and NAV (net asset value) trend, benchmarks, portfolio companies, capital deployed and LP geography.